**GitHub access for Claude Code plugins and repository checks**

Installing from the official Anthropic marketplace, or any other plugin marketplace or plugin hosted on GitHub, requires Claude Code to clone from `github.com` using HTTPS or SSH. To restrict clones of `owner/repo` sources to HTTPS, set `CLAUDE_CODE_PLUGIN_PREFER_HTTPS=1`. PR review status and the repository visibility check in auto mode, both for repositories on `github.com`, rely on a different host. Claude Code keeps working without those two checks if that host, `api.github.com`, is left off the allowlist.

```bash
export CLAUDE_CODE_PLUGIN_PREFER_HTTPS=1
```